The night before handing a Claude Code shortcut to his students, Mr. Lindqvist, a computing teacher, wants a list of what to verify so that he misses nothing basic.

The command-development skill in the plugin-dev plugin (anthropics/claude-plugins-official) provides a checklist to complete before releasing a Claude Code slash command. It has six categories: Structure, Functionality, Edge Cases, Integration, Quality and Distribution.

Structure concerns the file itself. It must be in the correct location, have the .md extension, contain correct Markdown, and have valid YAML frontmatter if frontmatter is present. Frontmatter is the block of settings between two `---` markers at the top of the file.

Functionality concerns what the command does. It should appear in `/help` with a clear description and execute without errors. Arguments should work as expected, file references should work, and bash execution should work if the command uses it.